**`/autofix-pr [prompt]` in Claude Code**

`/autofix-pr` spawns a cloud session that watches the pull request (PR) for your current branch and pushes fixes when CI fails or reviewers leave comments. It finds the open PR from your checked-out branch by using `gh pr view`. To watch a different PR, check out that PR's branch before running the command. It requires the `gh` CLI and access to cloud sessions.

```
/autofix-pr
```